**Q: What's a sensible TTL for my MCP server to grant on webhook subscriptions? I'm worried short ones will flood me with refresh calls.**

SEP-3415, the MCP Events Extension proposal created 2026-10-05, recommends finite grants from a few minutes up to about a day, which covers most deployments. The costs are asymmetric. Refresh traffic, meaning repeat `events/subscribe` calls, scales as O(1/TTL) and is negligible at any reasonable value. Your server may also clamp impractically short suggestions up to a minimum. Long grants cost subscription storage and slower reclamation of abandoned subscriptions, which scale as O(TTL). Past a day you save almost no refresh traffic while the retention burden keeps growing.

The range is guidance on defaults and not a ceiling. A client may suggest more through `ttlMs`, and a server MAY honor it.